**Resolving `request blocked: federated connections work only in agent sessions`**

The Claude Tag 403 reason `request blocked: federated connections work only in agent sessions` is cleared by changing where the test runs. Leave the direct message with `@Claude`, open a Slack channel where the AWS role connection applies, start a new thread, and repeat the test there. The connection applies in the channels where its access bundle applies, so pick one of those.